Running sessions halt, new sessions are refused, and every session's sandbox is ended: this is the combined result when an administrator pauses an agent flagged by risk detection in Claude Managed Agents. The sandbox loss outlasts the pause, since a resumed agent does not get those sandboxes back. The control that triggers all three outcomes is **Pause agent**.